**Prompts that remain after adding allow rules**

Marta, a data analyst, keeps adding allow rules in Claude Code to silence approval requests, but three kinds keep appearing. She uses auto mode, the permission mode in which a classifier model normally reviews actions instead of her. More allow rules won't help, because Claude Code prompts her directly in these cases even when a rule matches:

- An MCP tool is marked `requiresUserInteraction`.
- A connector tool is one that her organization set to `ask`. This holds in sessions where that setting reaches Claude Code.
- Claude reads from a network path.

When Claude opens a spreadsheet export stored on a network path, then, Marta gets a permission prompt and answers it herself. She should plan to be present for tasks that touch any of the three.